A DevOps contractor for a publishing house has put a new proxy in front of the editorial APIs and wants Claude to call through it. She enters `https://auth.example.com` and is turned away.

The **Connect a gateway** dialog on Claude Tag's **Federated agent access** page says: "That address is registered by a connected authorization server. Enter your gateway's address, or remove the server first." The address is already a connected authorization server's token endpoint or audience. In her case, a server was connected with that bare host as its **Issuer URL**. One address can't fill both roles, since a token sent to the gateway could be replayed to that server as a grant.

She has two choices. She can enter the host her gateway answers on, or free the address by clicking **Remove** in the server's row of the **Authorization servers** table before using it for the gateway.